The `running` status in Claude Managed Agents does not block input. A session accepts events while `running` as well as while `idle`, and messages are queued and processed in order. There are exceptions. A session waiting on the client (`stop_reason: requires_action`) or paused at its budget (`budget_reached`) takes only settle events, which resolve work already in progress: `user.tool_confirmation`, `user.tool_result`, `user.custom_tool_result` and `user.interrupt`. With async tools, a session waiting on the client usually takes a `user.message` too.